**`HttpRequest.Builder::header` as the setter for trace context**

`HttpRequest.Builder::header` is the third argument to `inject` when a Java application calls the Claude API without the Anthropic SDK, over raw HTTP or another client. Together with `Context.current()` and `requestBuilder`, it lets `W3CTraceContextPropagator` place the active OpenTelemetry span's trace context in the request headers. The API spans are thereby connected to the application's own traces.

```java
W3CTraceContextPropagator.getInstance().inject(Context.current(), requestBuilder, HttpRequest.Builder::header);
```